A real estate listing tool has a settings button that lets a brokerage pay for its own Claude usage. The click handler makes a preparatory call to start the approval and then forwards the browser to the approval page. A reviewer notices that the forwarding happens whether or not the call worked.

The button starts the approval flow for Linked billing, a Claude Platform beta for the Claude API in which a customer approves your OAuth app once so that you can bill requests to their Claude organization. The preparatory call is the pushed authorization request, which comes before the customer approves and before the code exchange.

If the pushed authorization request fails, don't redirect the browser. The handler should check the result of that request first and send the brokerage's admin onward only when it succeeded.